Bolt is a vibe coding tool, meaning that its users build full applications by describing them in natural language. StackBlitz, a North American software startup, builds Bolt, and the Claude Agent SDK powers it. That SDK is a collection of tools for building agents on top of Claude Code. Bolt comes with built-in integrations for databases, payments and deployment.